**Pairing an approval with what happened next**

A site reliability engineer, Hana, matches Cowork approvals to outcomes by lining up timestamps, and the pairing breaks when several tools run within moments of each other.

Cowork's OpenTelemetry export, available on Team and Enterprise plans (Claude desktop app 1.1.4173 or later for sessions on a user's computer), offers an exact key. The `tool_decision` event is logged when a tool permission decision is made, and the `tool_result` event is logged when a tool completes execution. Both carry `tool_use_id`, a unique identifier for the tool call, and the two events for the same call have the same value.

Hana joins the two event types on `tool_use_id`. One row then shows `decision` and `source` from `tool_decision` next to `success`, `duration_ms` and `error` from `tool_result`.